**When the provider offers less room than the model has**

Lucía administers Claude Desktop for a game studio. Through the studio's LLM gateway, the provider serves a model that natively handles 1M tokens but gives it only a 200K window. She has been telling developers to restart their sessions before they grow too long.

The fix is to set the auto-compact window, which makes sessions compact earlier. Compaction means that the session asks the model to summarize the conversation and continues from the summary.

The mismatch arises because a session can't read the real window through a gateway. From Claude Desktop 2.19675.0, a standard picker entry for a model recognized as natively 1M assumes 1M tokens, so requests past the provider's 200K limit fail. The session then compacts and retries only if the provider's too-long error reaches it unchanged. Anthropic's instructions for this are titled "Set the auto-compact window".